**Q: We're a consultancy whose clients run on different clouds. I figured one Claude SDK client would detect AWS or Google from the credentials. Is that how it works?**

You choose the client class yourself, because each cloud route to Claude has its own:

| Route | Client class |
| --- | --- |
| Claude in Amazon Bedrock | `AnthropicBedrockMantle` |
| Amazon Bedrock through `bedrock-runtime` (legacy) | `AnthropicBedrock` |
| Claude Platform on AWS | `AnthropicAWS` |
| Claude Models on Google Cloud (Anthropic managed) | `AnthropicGoogleCloud` |

Three of the four routes involve Amazon, so knowing that a customer is "on AWS" doesn't settle the choice. Ask which of those three routes the customer uses, then pick the matching class. Each route's documentation page shows its client per SDK language.